**Missing assessment error in the Decision & Notification subskill**

The Decision & Notification subskill (Subskill 2) of the Prior Authorization Review skill, in Anthropic's anthropics/healthcare GitHub repository, depends on `waypoints/assessment.json`, the consolidated assessment that Subskill 1 produces. Its error-handling instructions cover the case where that file is absent. Claude is told to display this message:

```
Assessment file not found - Subskill 1 must be completed first. Return to main menu.
```

The message names the problem, identifies the earlier step as a prerequisite, and directs the user back to the main menu.